**Finding the review cases that await a response**

Whether Anthropic is still waiting is what separates the two groups of review cases in the Claude platform's beta Compliance API. To narrow cases to those where Anthropic still awaits a response, filter by `"open"`. To see those it no longer waits on, filter by `"closed"`. These two strings are the values of the type `BetaComplianceReviewCaseStatusFilter`.